Budget pressure can make a team consider removing its frontier Claude model and running everything on a cheaper one. Claude Platform supports a middle route. The team keeps the frontier model, adds a lower-cost model beside it, and divides the work so that the cheaper rate covers most of the tokens. Spending goes down while the frontier model remains available for its share of the job. This pairing of a lower-cost model with a frontier model is called a multimodel strategy.